A `SessionEnd` hook that still stops at 1.5 seconds despite a larger timeout in the environment points to an older Claude Code build. Versions earlier than v2.1.268 treated `CLAUDE_CODE_SESSIONEND_HOOKS_TIMEOUT_MS` as a change to the shared budget only, so hooks with no `timeout` in their configuration kept getting canceled at the default. On those versions the hook needed its own `timeout`; newer versions pass the variable's value to each hook that lacks one.